Which of these labels can a developer give a custom Agent Skill on the Claude API: `dcf-model`, `DCF Model` or `ask-claude`? Only the first. The second has uppercase letters and a space, while the allowed set is lowercase letters, numbers and hyphens. The third uses `claude`, which is reserved along with `anthropic`. Anything longer than 64 characters or containing XML tags is also ruled out. These constraints govern the `name` field in the YAML frontmatter of `SKILL.md`, the Skill's top-level file.